A product manager at a startup has built a tool on Claude for large companies' security teams. She has seen other vendors presented to Anthropic's enterprise customers and wants to know how her product could appear alongside them.

The route is a listing on Claude Marketplace, whose "Agents and products" page shows Claude-powered software from Anthropic's partners. A partner submits its product, and Anthropic's team reviews it for eligibility. Anthropic states what it lists: "Claude-powered products built for the needs of enterprise customers." Her product therefore has to be powered by Claude and built for enterprise needs, and a submission leads to a review before any listing. On the customer side, eligible organizations can put a portion of their Anthropic commitment toward eligible products from participating partners, an option that is in limited preview.